**Q: I @-mention a file in my repo that's really a symlink to a shared folder outside the project. After updating Claude Code it stopped getting attached. Is this a bug?**

It's a deliberate change. Claude Code 2.1.354 (December 21, 2026) changed @-mentions so that they leave out some symlinks whose target sits outside the project. To attach the file again, add a `Read` allow rule (a permission rule that permits reading) for the file that the symlink leads to. The rule has to name the real target in the shared folder, so check where the link points before you write it. The change covered some such symlinks, not every one. Run `claude --version` to see whether you're on 2.1.354 or later.